Farid administers Azure for a construction software vendor. His developers use Claude in Azure Foundry under a subscription configured so that no prompts are kept, and they have asked for a Mythos-class model. He looks for a way to allow it for one project inside that subscription.

For Claude in Azure Foundry, retention is configured for each Azure Subscription. Covered models (Mythos-class models and future models with similar capabilities that Anthropic designates) require prompts and outputs to be retained for 30 days, under a policy effective June 9, 2026. Because his subscription has Zero Data Retention configured, Farid needs to create a separate Azure Subscription and have the developers use it to access covered models. This step applies only to organizations that have Zero Data Retention configured.